# Briefing: Claude and Google Workspace, October 6, 2026

**What was announced.** On October 6, 2026, Anthropic announced two ways for Claude to work with Google files. The first was Claude for Google Workspace, an add-on that was then in public beta on all paid Claude plans. It places Claude in Google Docs, Sheets, and Slides so that people can work with it directly in the files they have open. The second was a set of new Google Docs, Sheets, and Slides connectors, also in beta, which Claude uses to create and edit Google files from within Claude itself.

**The add-on.** Claude appears in a sidebar next to the file, which removes the need to switch between apps or browser tabs. From there it can read the open doc, sheet, or deck, see which text, cells, or slides are selected, and change the file directly.

**The connectors.** Here the work begins in a Claude chat. A user pastes a link to a Google file or asks for a Google doc, sheet, or deck, and Claude creates or edits it from the conversation. On supported setups, the file opens in a pane beside the chat. What Claude can access through the connectors matches the user's existing Google sharing permissions.

**Enterprise controls.** For organizations on Enterprise plans, Anthropic stated that controls such as the Compliance API, customer-managed encryption keys (CMEK), and OpenTelemetry audit export apply to the add-on too.